**Finding a subagent task that went to the cloud**

Claude Code can hand a subagent task to a cloud session. A TypeScript Agent SDK app that wants a link to that session reads `sessionUrl` from the `Agent` tool's result, and reads `taskId` for its identifier. The same result includes `description`, `prompt` and `outputFile`, but it has no `agentId` field. These fields belong to the `AgentOutput` variant whose `status` is `"remote_launched"`.

```typescript
// out: AgentOutput
if (out.status === "remote_launched") {
  console.log(out.taskId, out.sessionUrl);
}
```